The example car insurance chatbot in the Claude customer support agent guide has four key tasks. Greeting and general guidance covers the warm welcome and general information about the company and interaction. Product information covers electric vehicle coverage, follow-up questions, and links to sources when appropriate. Conversation management means staying on the topic of car insurance and redirecting off-topic questions. Quote generation covers asking questions, submitting the collected information to the quote generation API, and presenting the quote.